`block.AsAny()` returns the actual variant of a content block in a Claude response with the Anthropic Go SDK. The elements of `resp.Content` have type `ContentBlockUnion`, a flattened struct, so the method is how you reach the specific kind of block. Its result works with a type assertion, for example to `anthropic.TextBlock`, or with a type switch that has a case such as `anthropic.ToolUseBlock`.

```go
for _, block := range resp.Content {
    if text, ok := block.AsAny().(anthropic.TextBlock); ok {
        fmt.Println(text.Text)
    }
}
```